**Decision guide: options of the Rootly MCP server**

The Rootly MCP server opens the Rootly incident management platform to MCP clients, the applications that connect to such a server and use its tools. Its Claude marketplace listing describes several options, and a team adopting the server has four questions to settle.

**Which client will connect?** Claude is one possibility. Cursor, Windsurf and Gemini are also named, and the listing says other MCP clients can be given access too.

**How will the connection authenticate?** There are two supported routes: signing in with OAuth2, or using an API token.

**Which tool profile fits?** The server comes with two tool profiles, one called full and one called slim.

**Should the agent only read?** Read-only mode is optional, and the listing presents it as meant for analytics-focused teams. A team that wants an agent to set things up in Rootly has a different goal, and the listed tools include ten `create_` tools for catalogs, forms and configuration:

- Catalogs: `create_catalog` and `create_catalog_entity`
- Forms: `create_custom_form`, `create_form_field`, `create_form_field_option` and `create_form_set`
- Other configuration: `create_cause`, `create_custom_field`, `create_dashboard` and `create_environment`

A team focused on analytics is therefore the stated audience for read-only mode, while a team building catalogs, forms or dashboards through an agent is interested in the `create_` tools above.